**`ant beta:worker run` and `handle_item()` share a duty**

`ant beta:worker run`, the CLI command that handles one claimed session and exits, posts the work item's stop signal when the session's work ends. So does `handle_item()` (TypeScript: `handleItem()`; Go: `HandleItem()`), the `EnvironmentWorker` method for an already claimed item. In self-hosted Claude Managed Agents (beta), a work poller loop that calls `handle_item()`, or launches a sandbox running either one and moves on, should set `auto_stop` (TypeScript: `autoStop`; Go: `AutoStop`) to `false` (Python: `False`; Go: `param.NewOpt(false)`).